**Downtime cost per hour in the Claude for Manufacturing `onboarding` skill**

Downtime cost per hour is one of the commercial rates captured in Step 10 of the `onboarding` skill, which sets up the Claude for Manufacturing plugin for a plant. The skill tells Claude to ask for this figure explicitly and never to compute it during setup. It also states the consequence of leaving the figure out: without it, the morning report prices scrap only, "permanently, and quietly."